Sharing and publishing are two ways to distribute a skill you created on Claude Team and Enterprise plans. Sharing gives the skill to specific people or groups, and you keep control of it; group sharing is for Enterprise plans only. Publishing submits the skill to your organization's library and hands it to the organization. To make a skill available to the entire organization, publish it rather than share it. Skill sharing works in both chat and Cowork.